**Q: We already have a Claude Managed Agents prototype working. Which tutorials deal with changing prompts without breaking things, and with running it for real users?**

Two guided tutorials match those concerns, as the launch-your-agent example bank (collected 2026-06-14) describes them. CMA_prompt_versioning_and_rollback covers agent versioning, regression detection, version pinning and rollback, and the skill associates it with iteration and eval regression. CMA_operate_in_production covers MCP toolsets, vaults that hold credentials per end user, webhooks and resource lifecycle; the skill ties it to the credentials question in its interview. Both are Python notebooks in the `managed_agents/` folder of anthropics/claude-cookbooks.